**We got a `lapsed` event but touched no settings**

*The Compliance API Activity Feed shows `lapsed` for one of our Security posture attestations. Nobody changed a setting. Does this mean the control failed?*

Not by itself. A `lapsed` action on an `org_security_control_attestation_updated` activity means the check result, or the control's current value, differs from the one the attestation was saved against. That current value can change without any setting changing, for example when Anthropic rewords it. The `status` field is not a new verdict either: it shows the value that ended, which can be `completed`, `accepted_risk`, or `control_failed`. Timing can also mislead you, because the activity can come later than the change that caused it.